For a complete conversation loop with streaming responses carried over WebSocket, Anthropic offers an example that places the Claude Agent SDK behind a React + Express chat interface. Developers looking for it will find it in the `anthropics/claude-agent-sdk-demos` repository under the name Simple Chat App. Because it is a demo application meant to be run locally, it should stay out of production and should not be operated at scale.